**`cannot be disallowed` from `claude plugin eval`**

When the Claude Code command `claude plugin eval` reports `cannot be disallowed`, check two things about the `--disallow-tools` option. The value must be a built-in tool's exact name, and the eval target must come before `--disallow-tools` on the command line. The working order looks like this, with placeholders for the target and the tool name:

```
claude plugin eval <target> --disallow-tools <exact built-in tool name>
```